A data engineer's code lives on a Linux server, while his company reaches Claude through Amazon Bedrock using an AWS profile named `analytics`. He wanted to work on that server from Claude Desktop on his laptop and wasn't sure which machine's AWS login would be used.

Code sessions over SSH cover this. Claude Desktop v7.37095.0 (2026-11-24) added them for Linux and macOS hosts in third-party (3P) deployments that use Bedrock with a named AWS profile. Claude Code signs in with the host's own profile of that name, and the local computer's AWS credentials are not sent.

The server therefore needs its own profile called `analytics`, since the one on the laptop doesn't travel with the session. The administrator's `sshHostAllowlist` setting limits which hosts people can open, so it has to permit his server.